An Amazon Bedrock streaming response with an unexpected content-type is a failure that Claude Code does not retry. The reason is that the gateway or proxy rewriting the response would rewrite the retry in the same way. This no-retry handling requires Claude Code v2.1.208 or later.